A systems engineer studying the Claude for Manufacturing plugin, a reference implementation in Anthropic's claude-plugins-official repository, wants to know what catches a reply that accidentally carries part of a pasted token or a number someone typed.

The plugin's shared file `secret-config.md` prescribes a check before sending. The skill reads its reply once more, looking for two things. The first is any run of eight or more characters from a pasted credential, so a fragment counts as well as the whole string. The second is any rate number the user typed that appears outside the approval draft, the preview in step 10 of the `onboarding` skill where a typed rate may be shown once before it is saved.

If either turns up, the sentence is rewritten around "the token you pasted" for a credential or "the rate you gave" for a rate.